`github.com/anthropics/anthropic-sdk-go/v2/googlecloud` is the Go package behind `googlecloud.NewClient()`, the beta SDK client for Claude Models on Google Cloud (Anthropic managed). C# gets its version of the client from `Anthropic.GoogleCloud`. PHP and Ruby each install two packages, `anthropic-ai/sdk` with `google/auth` for PHP and `anthropic` with `googleauth` for Ruby.

```bash
# Go
go get github.com/anthropics/anthropic-sdk-go/v2/googlecloud
# C#
dotnet add package Anthropic.GoogleCloud
# PHP
composer require anthropic-ai/sdk google/auth
# Ruby
gem install anthropic googleauth
```